**Learning that an MCP server's resource list has changed**

The set of resources on a Model Context Protocol (MCP) server may change over time, and a client can ask to be told when it does. Two conditions apply in specification version 2026-07-28. The server must have declared the `listChanged` feature of the `resources` capability:

```json
{
  "capabilities": {
    "resources": {
      "listChanged": true
    }
  }
}
```

The client must also have opened a `subscriptions/listen` stream with `resourcesListChanged: true`. With both in place, the message the server SHOULD send after a change to the list is `notifications/resources/list_changed`.